**Choosing and catching thinking-mismatch behavior in Python**

Accounts created on or after August 31, 2026 get a 400 by default when a Claude Sonnet 5.5 thinking block is replayed over changed history, while older accounts must opt in. To get the same handling on any account, state it in the request: `"error"` to reject, `"drop_block"` to discard the block. In the Claude API's Python SDK, `anthropic.BadRequestError` catches both a prefix mismatch and a bad signature. The call goes through `client.beta.messages.create` with the beta `thinking-binding-controls-2026-08-01`.

```python
try:
    result = client.beta.messages.create(
        model="claude-sonnet-5-5",
        max_tokens=16000,
        thinking={
            "type": "adaptive",
            "display": "summarized",
            "block_binding": {"prefix_mismatch_behavior": "error"},
        },
        tools=tools,
        betas=["thinking-binding-controls-2026-08-01"],
        messages=messages,
    )
except anthropic.BadRequestError as e:
    print(f"ERROR: {e}")
```